A disabled injection location on a Claude Managed Agents (beta) `environment_variable` vault credential leaves the placeholder untouched. The placeholder is the opaque string that stands for the secret inside the sandbox, and in a location that `injection_location` has turned off it is not replaced and not removed. The request still goes out, carrying that literal string to the third party. The same symptom appears when the destination host falls outside the credential's `networking.allowed_hosts`, so those are the two settings to check.